The Content Mapping Reference, a file of the pitch-deck skill in the Pitch Agent plugin of Anthropic's anthropics/financial-services repository, notes that each pitch deck template has its own style and tells Claude to observe it. Five conventions are named: the color scheme used for headers, backgrounds and accents; the fonts and sizes already set; box styling, meaning whether content boxes have sidebars, borders or shading; the bullet symbols in use; and how parallel sections are aligned.